The follow-up email example in the Brand Voice plugin (Tribe AI's plugin for Claude Cowork) labels its enforced, fictional rewrite with two voice attributes beyond Data-driven. It is Approachable because it offers two paths without pressure: a call to walk through the benchmarks, or self-serve reading of the attached report. It is Confident because sharing proprietary insights positions the sender as an expert. Its tone is medium energy, meaning informative and not pushy, and medium formality, meaning professional but not stiff.